**A saved Plugin version may not change the timestamp right away**

A Plugin version saved in claude.ai can sit waiting for its content scan before claude.ai serves it to members. Storing that version does not necessarily move the Plugin's timestamp. The move comes later, at the point where the version becomes the served version. A Claude Enterprise administrator reading the Plugins API may thus find a newly stored version while the `BetaPlugin` object's `updated_at` still shows the earlier date-time.